One developer at a travel company has been told to "get the safeguards running" for an internal fare-analysis tool. He needs to know whom to invite to the kickoff meeting.

Enterprise Frontier Safeguards (EFS), in beta on Claude Models on Google Cloud (Anthropic managed), involves three roles:

- **A cloud admin** runs a setup file that comes from the Claude Console. The file creates the Google Cloud Storage bucket and a key, and it gives Anthropic access.
- **An Organization Admin** works in the Claude Console. This person connects the bucket, turns on EFS for each workspace, and attaches any key.
- **Reviewers** from the company's own team review Safety Cases once setup is done.

His invitation therefore goes to a cloud admin, an Organization Admin, and whoever will take on the continuing review work.